For a mobile game studio, Claude works through level files all night, checking each for broken spawn points. The developer wants stale file dumps dropped automatically and wants Claude to hold notes that outlast them, and asks whether this takes two separate calls.

One request does it. Context editing, a beta feature that clears old content before the prompt reaches Claude, and the memory tool, which lets Claude write to and read memory files, are enabled together. In the Python SDK:

```python
response = client.beta.messages.create(
    model="claude-opus-5-6",
    max_tokens=4096,
    messages=[{"role": "user", "content": "Check every level file for broken spawn points."}],
    tools=[{"type": "memory_20250818", "name": "memory"}],
    betas=["context-management-2025-06-27"],
    context_management={"edits": [{"type": "clear_tool_uses_20250919"}]},
)
```

The `tools` entry adds memory, the `clear_tool_uses_20250919` edit turns on tool result clearing, and `betas` carries the beta header. The studio's own file-reading tool joins the same `tools` list. With Claude Opus 5.6, the API gives no warning ahead of clearing, so the notes need testing.